A dictionary field, such as `dict[str, float]` in the Python SDK or `z.record()` in the TypeScript SDK, is sent by the Claude SDKs as an object with no keys. With structured outputs, which hold Claude's output to the schema, the field then comes back as `{}` and no error is raised. One fix is to list the keys in the schema. The other is an array of `{key, value}` items:

```json
{
  "type": "array",
  "items": {
    "type": "object",
    "properties": {
      "key": {"type": "string"},
      "value": {"type": "number"}
    },
    "required": ["key", "value"],
    "additionalProperties": false
  }
}
```